**Q: For my report on a Claude API message thread trial, I planned to average latency over all calls and filter out the failures as noise. Anything wrong with that?**

Two things. First, a message thread, which lets later calls send only their new messages, can't change a conversation's opening call. Read time to first token (TTFT) over the calls after the first. Second, keep failed continues and retries in the numbers. A continue that can't go on causes the whole conversation to be sent again, which is slower than no thread, so filtering those out flatters the result.

Next to TTFT, report request bytes per call. Bytes vary far less than seconds, which makes them a steadier signal of what the thread left out.